# How to get a postmortem PDF in Part 4 of "Ship Your First Managed Agent"

Part 4 of Anthropic's "Ship Your First Managed Agent" workshop, in the anthropics/cwc-workshops repository, covers file output and takes about 10 minutes. By this point the workshop's on-call dashboard has an SRE agent built on Claude Managed Agents, and the last step lets it hand over a file.

1. Give Claude Code this prompt:

```
let it write a postmortem PDF
```

Claude Code attaches a second skill, `postmortem-report`, and implements the download. A skill is a folder of instructions for the agent.

2. In the dashboard chat, ask: "Write the postmortem PDF."

3. Wait while the agent builds the file. The `postmortem-report` skill only says what a postmortem must contain. The agent writes its own code, runs it in the sandbox (its cloud container) and computes the charts from the log.

4. Click the download button that appears under the chat. Anything the agent writes under `/mnt/session/outputs/` comes back through the Files API, which is how the PDF reaches you.

An optional follow-up shows how to change the report. Give Claude Code one more prompt:

```
make the postmortem open with a one-page exec summary
```

Then start a new session and ask for the PDF again. Nobody touches layout code, because the agent rewrites its own. Editing the skill's folder publishes a new version of the skill.